Someone who wants Claude Code to find high-value work needs auto mode plus a qualifying plan: Max, Ultra, Enterprise, or a Premium seat on Team. Standard seats are excluded. An organization can still stand in the way, in which case the user sees `Your organization doesn’t allow this upload` or is told to ask an admin to turn the command on. The command behind these conditions is `/big-bets`, and its plan error reads `/big-bets needs a Max, Ultra, or Enterprise plan, or a Premium Team seat`.